**Q: Setting up the Claude cost endpoint in a REST client, no SDK involved. Is the beta header a one-time opt-in, or what exactly do I send?**

It goes on every request. The Usage and Cost Analytics API is in beta, and each direct HTTP call carries the beta header, an `anthropic-version` header and one credential:

```text
GET /v1/organizations/analytics/cost
anthropic-beta: analytics-usage-cost-2026-08-24
anthropic-version: <version>
x-api-key: <your key>
```

When you authenticate with an access token instead of a key, replace the `x-api-key` line with `authorization: Bearer <your token>`. The same headers apply to `GET /v1/organizations/analytics/usage`. Should you later move to the Anthropic SDK or the `ant` CLI, both add `anthropic-beta` and `anthropic-version` for you.